External Agents were built by Notion using Claude Managed Agents. They pair Claude's strengths in coding and file editing with Notion as the place where teams collaborate. Eric Liu, Product Manager at Notion, demos how Notion built them in Anthropic's on-demand webinar "How to ship and scale agents with Claude Managed Agents," in a segment that comes after the workshop's hands-on build.